**Is the sample URL check for Claude's SDK browser toolset safe to ship as is, and what exactly does it let through?**

Treat it as an example, not a production policy. Written for the beta browser toolset in the Anthropic Python and TypeScript SDKs, it accepts `about:blank` outright. It prepends `https://` when the URL has no scheme, and swaps `\` for `/` because browsers read backslashes as slashes in web URLs. Unparseable URLs are rejected. The rest pass only if the scheme is `http` or `https` and the host equals, or is a subdomain of, `example.com` or `iana.org`.

```typescript
const ALLOWED_HOSTS = ["example.com", "iana.org"];
const SCHEME_PREFIX = /^[a-z][a-z0-9+.-]*:/i;

function isAllowed(url: string): boolean {
  if (url.toLowerCase() === "about:blank") {
    return true;
  }
  const withScheme = SCHEME_PREFIX.test(url) ? url : `https://${url}`;
  const parsed = URL.parse(withScheme.replaceAll("\\", "/"));
  const host = parsed?.hostname ?? "";
  const listed = ALLOWED_HOSTS.some((name) => host === name || host.endsWith(`.${name}`));
  return (parsed?.protocol === "http:" || parsed?.protocol === "https:") && listed;
}
```